# Design note: two export paths for Claude traces

**Goal.** A ticket service built on the Claude Python SDK should show its own spans, the SDK's spans and the Claude API's spans in one OpenTelemetry (OTel) trace. Both SDK and API tracing are in beta.

**Path 1: SDK spans.** The SDK exposes no exporter settings and emits into the OTel provider that the application registered, so this path is ordinary OTel configuration with `BatchSpanProcessor(OTLPSpanExporter())`. These variables must be set before the process starts:

```bash
export OTEL_EXPORTER_OTLP_ENDPOINT="http://localhost:4318"
export OTEL_EXPORTER_OTLP_HEADERS="authorization=Bearer <token>"
export OTEL_SERVICE_NAME="ticket-service"
```

The endpoint is a base URL, to which the exporter adds `/v1/traces`. The address shown is the default OTLP/HTTP port of a local OpenTelemetry Collector. Headers are comma-separated key=value pairs, needed only if the receiver requires auth. The service name is optional and overrides the Resource defined in code.

In production the service sends to a Collector rather than directly to the vendor. This vendor-neutral proxy batches, retries, redacts and fans out spans, and it keeps vendor credentials out of application code. The service uses `BatchSpanProcessor`, not `SimpleSpanProcessor`, and calls `provider.shutdown()` at exit to flush the last batch.

**Path 2: API spans.** SDK spans can't show model runs, server tools, compactions or Managed Agents turns, since those occur inside the API. A telemetry destination, an OTLP/HTTP endpoint plus headers registered in the Console, receives them directly. It requires no code, covers SDK and non-SDK clients alike, and can be scoped to all or some workspaces, with up to 10 per organization. This path exists on the Claude API only.

**Joining.** API spans carry `service.name=claude-platform`. For a Messages API call, a SERVER span such as `anthropic.messages.create` shares the SDK CLIENT span's name and nests under it via `traceparent`, with INTERNAL children for model runs, server-tool uses and compaction.